# Briefing: configuration, workspaces and hand-offs in infringement-triage

**Subject:** the infringement-triage skill in the ip-legal plugin of Anthropic's claude-for-legal repository, which flags infringement factors for attorney review.

**Practice profile.** The skill's first instruction to Claude is to read `~/.claude/plugins/config/claude-for-legal/ip-legal/CLAUDE.md`. A profile that still holds `[PLACEHOLDER]` has not been configured, and Claude is to stop and point the user to `/ip-legal:cold-start-interview`.

**Matter workspaces.** A matter workspace is a folder of context and outputs for one matter. Claude checks `## Matter workspaces` in the practice-level CLAUDE.md. For in-house users the default value of `Enabled` is `✗`, in which case practice-level context is used and the matter machinery is invisible. When workspaces are enabled, the skill sets these rules:

- With no active matter, Claude asks which matter applies. The user runs `/ip-legal:matter-workspace switch <slug>` or says `practice-level`.
- Claude loads the active matter's `matter.md` for matter-specific context and overrides.
- Outputs go to `~/.claude/plugins/config/claude-for-legal/ip-legal/matters/<matter-slug>/`.
- Files from another matter are never read unless `Cross-matter context` is `on`.

**Private practice.** If the practice is private and no matter is active, the skill says to open one. Triages of this kind often lead to a cease-and-desist or a takedown, so the triage, the letter and any downstream response should share a workspace.

**Hand-offs.** A triage closes with recommended next steps, plus the non-lawyer gate when the user's role is non-lawyer. Where the practice posture supports assertion, Claude offers `/ip-legal:cease-desist` for the letter or `/ip-legal:takedown` for the takedown. The skill limits this to an offer and says not to draft automatically.